After switching a Python app to the `AnthropicGoogleCloud` client for Claude Models on Google Cloud (Anthropic managed), old environment settings may still be in place. That client disregards three of them: `ANTHROPIC_API_KEY`, `ANTHROPIC_AUTH_TOKEN`, and `ANTHROPIC_BASE_URL`. The `ant` CLI shares only part of this behavior. It doesn't route this offering's requests to `ANTHROPIC_BASE_URL` or `--base-url`, but it can use a leftover API key or authentication token, so unset those before running it.